`_repos/clones/<host>/` is the folder, inside the base folder, where the Claude Code self-hosted runner puts a second host name's clone of the same owner/name as of version 2.1.329; no clone moves because of this change. In the same release, repositories with unusual characters in their address path clone anew in a new folder. Rules and volumes that name the old folder stop applying, and the old clone stays put.